**Capping the tool execution loop in the Anthropic TypeScript SDK**

By default, the beta tool runner in the Anthropic TypeScript SDK places no limit on how many tool execution iterations it performs. A developer who wants an upper bound passes a number when creating the runner with `toolRunner()`, in the same object as `model`, `messages` and `tools`. That optional parameter is named `max_iterations`. Below, `weatherTool` is an existing tool and the bound is 3.

```ts
const runner = anthropic.beta.messages.toolRunner({
  model: 'claude-sonnet-5-6',
  max_tokens: 1000,
  max_iterations: 3,
  messages: [{ role: 'user', content: 'Compare the weather in two cities.' }],
  tools: [weatherTool],
});
```